**Question.** New admin here. A colleague says Claude Enterprise has some malware-style check for custom Skills. What's it called, and which products does it protect?

**Answer.** The setting is named **Plugin security scanning**. In claude.ai, open **Organization settings** and go to the Policy settings page:

https://claude.ai/admin-settings/plugins/policy

It controls automated security scanning for custom Agent Skills, the directories of instructions, scripts and resources that members add for Claude to use. Claude Enterprise organizations can turn it on, and it then covers two products: claude.ai and Claude Cowork.

The Claude API falls outside its reach. Skills uploaded through the Skills API (`/v1/skills`), including from the Claude Console, aren't scanned. Scanning also doesn't apply to organizations with certain data handling configurations, such as customer-managed encryption keys (CMEK), zero data retention (ZDR), or HIPAA readiness.